After watching a small team build a working expense app quickly with AI tools, a venture investor asks why an established vendor would keep its lead once anyone can copy its features. David Horn, who leads AI at Brex, accepts the premise. In Anthropic's case study on Brex's use of Claude, he said, "As AI makes software development more accessible, technical features alone won't differentiate solutions."

His answer points to assets other than software: "What will really matter is our expertise in compliance and our strategic collaborations—things AI can't replicate." Horn added that those are "exactly the areas where Brex excels, and why we'll continue to lead in spend management." The investor therefore has Brex's argument in two steps: easier development weakens features as a differentiator, and compliance expertise and strategic collaborations remain. Both steps are Horn's own view about his company.